**Q: At what point do I stop debugging our Google Workspace SSO and provisioning for Claude and ask for help? What should I send?**

For Enterprise plans and Console organizations using SCIM provisioning, contact Claude's Support team in these cases:

- SCIM and SSO attributes appear identical, but people still cannot access their seats.
- You need confirmation of the email that Claude recorded during SCIM provisioning for specific people.
- You need ghost accounts (wrong-email seats) or rogue free organizations cleaned up.
- People hit an out-of-seats error despite available contracted seats.

Include your organization's domain, the affected person's email, and screenshots of your attribute mappings.